Because memory curation in Claude Managed Agents happens asynchronously, the request that starts it returns before the work is done. The reply records when the job was made in `created_at`, lists nothing under `outputs`, and leaves four fields null: `session_id`, `ended_at`, `archived_at` and `error`. That reply is the complete `dream` resource, and its `status` is `"pending"`. Dreams are available on the Claude API as a research preview.

```json
{ "type": "dream", "status": "pending", "outputs": [], "session_id": null, "error": null }
```